A partner has packaged a weather-data company's connector together with several others for farmers to install in one step. The company's developer installs the package and sees no account-creation prompt, and a field rep using an Android phone reports the same.

Where a person connects affects sign-up from your connector, a Signing in with Claude beta feature. A plugin is a bundle of connectors and tools, and when someone adds a plugin that includes the connector along with others, Claude doesn't display the **Continue with Claude** dialog box at that moment. It can still appear later, during the plugin's setup, so the developer should watch for it there. The rep's case is different: Claude for iOS and Claude for Android display no such dialog box. Neither observation alone shows a fault in the company's server.